Sales in a Big Cartel shop can fail when shipping regions, dispatch, taxes, returns, preorder delivery or trust signals are unclear. Reducing those failed sales is the purpose of a skill in the BigCartel Sales & CRO Skills - Automations.app plugin, which is listed in the Claude marketplace. The skill's name is improve-big-cartel-shipping-and-trust.